**I'm testing from a terminal. What does a working curl call for listing memory versions look like, headers included?**

This request calls List Memory Versions, the Claude API's beta endpoint for a memory store's version history:

```bash
curl https://api.anthropic.com/v1/memory_stores/$MEMORY_STORE_ID/memory_versions \
    -H 'anthropic-version: 2026-10-21' \
    -H 'anthropic-beta: agent-memory-2026-07-22' \
    -H "Authorization: Bearer $ANTHROPIC_API_KEY"
```

Set `MEMORY_STORE_ID` to the store's `memstore_...` ID and `ANTHROPIC_API_KEY` to your key. The three headers carry the API version (`2026-10-21`), the beta name (`agent-memory-2026-07-22`) and the key as a bearer token. One more header, `anthropic-workspace-id`, is accepted and optional. This form targets `api.anthropic.com`; Claude Platform on AWS and Google Cloud use different URLs and authentication.